**Q: I've been assuming `getUser(userId)` in the Zoom Video SDK for Web always hands back a participant. Safe? And where are the host controls?**

That assumption isn't safe. On `VideoClient`, both `getUser(userId)` and `getSessionHost()` are typed `Participant | undefined`, according to the Zoom plugin's navigation guide, so either can return `undefined`. The other participant info methods are `getAllUser()` (returns `Participant[]`), `getCurrentUserInfo()` (returns `Participant`), `getSessionInfo()` (returns `SessionInfo`), and the boolean checks `isHost()`, `isManager()` and `isOriginalHost()`.

Host controls sit on the same `VideoClient` object: `makeHost(userId)`, `makeManager(userId)`, `revokeManager(userId)`, `removeUser(userId)`, `changeName(name, userId?)` and `reclaimHost()`. Each of these returns `ExecutedResult`.